The Company Header of the S&P Global plugin's Sales/BD (business development) tear sheet is one horizontal band at the top. It shows the company name in large bold type, HQ, industry/sector, employees, latest annual revenue rounded to the nearest $B or $M, fiscal-year (FY) revenue guidance if earnings data provides it, and one headline metric such as adjusted earnings per share (EPS) or EBITDA margin. Ticker and exchange, market cap, and FY EPS or EPS guidance are included only for public companies. Enterprise value and beta are omitted because a sales audience doesn't need them.